**Hand-written loops: the reply for skipped desktop actions**

In an agent loop that you wrote yourself, a turn might contain a `left_click`, then a `type`, then a `key`, and the click might fail. The two later calls are skipped but still need an answer. Match what the Claude SDK tool runner does for the beta computer toolset (Python and TypeScript), character for character, and don't reuse it for browser calls, which have their own wording. The text is:

```
Not executed: an earlier computer action in this turn failed.
```